A campsite-booking site written in PHP syncs availability with partner portals, and a full sync lasts several minutes. Campsite owners trigger it through an assistant and want to keep editing prices while it runs. The developer knows the approach but not which `use` lines to write.

The approach is async tools on the Claude Messages API: reply at once with a running `tool_result`, send the real one later, and declare the wait tool in `tools`. The PHP SDK keeps these classes under `Anthropic\Messages`:

```php
use Anthropic\Messages\WaitTool20261101;
use Anthropic\Messages\ToolResultBlockParam\Status;

$client = new Client(requestOptions: ['maxRetries' => 10]);
$wait = WaitTool20261101::with(maxWaitSeconds: 600);
```

To mark the first reply as running, pass `status: Status::RUNNING` among the arguments of `ToolResultBlockParam::with(...)`, and don't set `is_error` on that block. The `maxRetries` option makes a short API overload less likely to end the loop during a sync, and 600 seconds caps a single wait, which the PHP code itself enforces.